An RSA key in Azure Key Vault that already serves as a customer-managed encryption key (CMEK) for Claude should not receive an AES version. Moving an existing key to AES isn't currently supported. Anthropic's strong recommendation of 256-bit AES applies to new keys, and RSA keys of 3072 bits or larger remain a supported type for Claude Platform and Claude Enterprise.